Moving an application from one Claude model to another can raise the question of whether its prompts should change. Answering it takes advice that is specific to a model, in addition to advice that holds for prompting in general. Anthropic gathers both kinds in a single guide for Claude Platform developers, and the title to look for is Prompting best practices.